**I'd expect `page=2` to fetch the second batch of Claude Academy enrollments. Is that how paging works?**

The `page` parameter on `GET /v1/organizations/academy/enrollments` takes a value that the Admin API hands you, so you don't count pages yourself. Each response has a `next_page` field, and the loop goes like this:

1. Make the first request with your filters and sort order, leaving `page` out.
2. Read `next_page` from the response.
3. If it's `null`, you've reached the last page and can stop.
4. Otherwise, request again with `page` set to that value.

Repeat the same filters and the same order on every follow-up request. If the first call used `order_by=updated_at` and `order=asc`, each later call carries those along with `page`.